A candle maker meets her accountant tomorrow and wants to know what her written monthly summary will cover. The month-end-prep skill in Anthropic's Small Business plugin gives its profit and loss narrative six parts:

1. The headline is one sentence.
2. Revenue explains what drove the number, naming products, services or customers if the data shows concentration.
3. Gross margin says whether it held, rose or compressed, and the main reason.
4. Key expenses covers any line that moved more than 10% month over month or is outside the normal range, one sentence each.
5. The bottom line gives net income versus the prior month, and Claude asks whether she has a target to compare.
6. The watch list names 1–3 things to monitor next month.

If her wax costs jumped 15%, that line would get its own sentence under key expenses.